**Fixing the Claude API 400 about modified thinking blocks**

*I assumed I could tidy up Claude's reply, thinking included, before sending it back with my tool's output. Now I get "`thinking` or `redacted_thinking` blocks in the latest assistant message cannot be modified". How should I build the request?*

Skip the tidying. The Claude API raises this 400 `invalid_request_error` because the thinking blocks you returned differ from the ones you received. Build the follow-up in two steps:

1. Put the whole assistant message back into the conversation exactly as it arrived, with nothing edited.
2. Append your `tool_result`, the block that carries your tool's output, after that message.

Note that the instruction covers the entire assistant message. Pass it through as one intact piece, and put the tool's output in the `tool_result` that follows.